While auditing configuration files, an engineer at a language-learning company finds `claude-opus-4-1-20250805` hard-coded in the service that grades learners' essays. Which model should replace it, and what was the deadline?

That ID is Claude Opus 4.1. On June 5, 2026, Anthropic announced the model's deprecation, with retirement on the Claude API scheduled for August 5, 2026. The announcement gave two months between notice and the scheduled retirement, and it recommended migrating to Claude Opus 4.8.

The change in the grading service is the model string:

```
before: claude-opus-4-1-20250805
after:  claude-opus-4-8
```

Token estimates deserve a second look during the move, since Claude Opus 4.1 predates Claude Opus 4.7, the model that introduced a tokenizer producing roughly 30% more tokens for the same text. The retirement date stated in the announcement was for the Claude API.